**Avoiding merge conflicts when the Anthropic Python SDK is regenerated**

A large addition can be safer than a tiny change in the Anthropic Python SDK. A whole new method, or a new block placed inside a method body, usually gets through regeneration without trouble regardless of its size. Altering a method's parameters or its request-building code is different, since the generator writes those lines and the next change to the OpenAPI spec is likely to collide with the edit. The reason is how anthropic-sdk-python handles generated files: fresh generator output is merged with existing edits, which preserves them but can conflict.